**Q: New here. Claude Academy lists "AI Fluency Framework & Foundations" and "AI Capabilities and Limitations." Aren't these basically the same course? I finished the second one and wonder if the first is worth it.**

They cover different sides of the subject. AI Fluency Framework & Foundations goes deep on the human competencies of using AI. AI Capabilities and Limitations supplies the machine-side context for those competencies, built around four properties of AI. Having finished AI Capabilities and Limitations, you have the machine side, and that course names AI Fluency Framework & Foundations as the natural next step for anyone who hasn't taken it yet.